`ONBOARD.md` in Anthropic's oncall-kit recommends two habits for reading a diagnosis from the Claude on-call agent. The first is to click one evidence link before acting, since every claim carries a link to the query, panel or diff behind it. A claim without a link is labeled a hypothesis and should be treated as one. The second is to take the confidence level as honest: the guide says "Medium" means medium, and that the "would change my mind" line tells a suspicious reader exactly what to check.